**I heard MCP has its own skill format now, separate from Agent Skills. Do I need to rewrite mine?**

That's a misunderstanding. The Model Context Protocol (MCP) Skills Extension, SEP-2640 (created 2026-04-23), defines only the transport binding, meaning how skills are delivered over MCP. The format is delegated entirely to the Agent Skills specification at agentskills.io: directory structure, YAML frontmatter, naming rules, and progressive disclosure, the model that governs how hosts stage content into context. The extension does not redefine, constrain, or extend that format, and future revisions of the Agent Skills specification apply automatically. Keep writing skills to the Agent Skills specification. For the MCP side, the current MCP specification takes precedence over SEP-2640, which is a historical record.